**Two AWS identifiers with different origins**

An investigator reading a Safety Case's flagged message on Claude Platform on AWS sees two values for the caller, and they don't come with the same assurance. One is the caller's identifier, `subject`; if it's the ARN of a role session, the name in it may be whatever the caller selected. The other is the IAM principal's ARN, signed by AWS. The beta Safety Cases API places that signed value in the `federated_actor` under `provider.signed_principal`.